Okta keeps rejecting the token requests of a restaurant chain's menu-description writer, so the job never gets as far as calling Claude. The app exists in Okta and its key is registered, but nobody has said what it may ask for.

The job uses Workload Identity Federation (WIF): it gets a JWT from Okta through the `client_credentials` grant and exchanges it for a short-lived Claude API access token. Okta rejects `client_credentials` requests that do not include a granted scope. Two things are needed on the custom authorization server:

1. At least one scope that the service app can request, for example `anthropic.access`.
2. An access policy with at least one rule that allows the service app to request that scope.

The request to Okta's `/v1/token` endpoint then has to name the scope, with `grant_type` set to `client_credentials` and `scope` set to `anthropic.access`.